**Q: Does Anthropic's legal plugin do anything for letters to our insurer, or is it only contracts and privacy?**

It covers insurance notifications too. The legal-response skill in Anthropic's Legal Productivity Plugin has an insurance category with three sub-categories: the initial claim notification, supplemental information, and a reservation of rights response. You call it with:

```
/legal-response insurance
```

According to the skill, a template in this category should give the policy number and coverage period, a description of the matter or incident, a timeline of events, and the requested coverage confirmation. As with the command's other categories, the output is not legal advice, and qualified legal professionals should review it before it is sent.